**Questions and answers on Savri in the Claude marketplace**

*What is Savri?*
It is a web analytics platform with a listing in the Claude marketplace on claude.com. The listing sums it up in one line: "Privacy-friendly web analytics, ask in plain English." Claude works with Savri through the Savri Claude Connector.

*What does Savri say about privacy?*
Savri calls itself privacy-first, and it makes four specific claims. It says that it is GDPR-compliant by default, that it uses no cookies, that it has no IP storage, and that it involves no PII, meaning personally identifiable information. These are Savri's own statements about its platform.

*Does connecting require an API key?*
No. The Savri Claude Connector authenticates with OAuth 2.0 with PKCE, which leaves the user with no API keys to copy.

*Which tools cover sites and traffic?*
Five of the connector's tools do. For sites there is `savri_list_sites`. For traffic data there are `savri_get_stats`, `savri_get_pages`, `savri_get_referrers` and `savri_get_countries`.

*How would a plain-English question map onto those tools?*
The tool names point the way. A question about which countries visitors come from fits `savri_get_countries`, while a question about referrers fits `savri_get_referrers`. Asking about top pages fits `savri_get_pages`, and asking which sites are available in Savri fits `savri_list_sites`.